**Our team buys most tooling through AWS. Can we get Voyage AI embeddings that way?**

Yes. The Claude Cookbooks embeddings guide (`third_party/VoyageAI/how_to_create_embeddings.md` in the anthropics/claude-cookbooks repository) states that Voyage AI embeddings are available on AWS Marketplace. Voyage AI is the partner that Anthropic names as its preferred provider of text embeddings, which are vectors of floating point numbers that represent strings of text. The guide splits AWS access into two steps. First you subscribe to the model package on AWS Marketplace, and then you deploy that model package. The same guide also covers two other ways to get Voyage embeddings: the `voyageai` Python package and the Voyage HTTP API.